**`timezone` in the daily-brief deployment**

The `timezone` value in `deployment.md` determines the zone in which the cron schedule of the daily-brief agent fires. Daily-brief is a Claude Managed Agents quickstart in anthropics/claude-quickstarts that posts a Slack brief every weekday morning. That value is not the only place a zone is set: the deployment's first message, which is the body of the same file, tells the agent which zone to use for dates. The two must be changed together.